Two mobile developers install the same plugin and compare notes. Mei typed a command and it finished with no questions. Jonas was asked to approve a new catalog and then to pick where the plugin should apply. Both used `/plugin install <plugin> --marketplace <source>` in a Claude Code session, which adds a plugin marketplace and installs from it.

The difference comes from the version and the kind of source. On Claude Code v2.1.339 or later, typing the command with a git address such as `owner/repo` installs the plugin with no confirmation step, at user scope, meaning enabled for you in every project on the machine.

On earlier versions, or when the source is a local path or a hosted `marketplace.json` URL, you confirm a marketplace you haven't added yet, then choose an install scope (user, project, or local) in the plugin's details.